Anthropic's clinical trial protocol skill, published in the `anthropics/life-sciences` GitHub repository, spells out a group of regulatory abbreviations in its example list for Section 10.14. IND is Investigational New Drug, IDE is Investigational Device Exemption, PMA is Premarket Approval, and IFU is Instructions for Use. GCP expands to Good Clinical Practice and ICH to International Council for Harmonisation. IRB denotes Institutional Review Board, ICF denotes Informed Consent Form, and CFR denotes Code of Federal Regulations. Claude is told to treat them as examples and produce a list specific to each protocol.